Example text under 10.1.9.1 in the NIH/FDA clinical trial protocol template, an asset in Anthropic's anthropics/healthcare repository, makes three points about source documents. All of them should be completed in a neat, legible manner to ensure accurate interpretation of data. Hardcopies of the study visit worksheets will be provided for use as source document worksheets, recording data for each enrolled participant. Data in the electronic case report form (eCRF) derived from source documents should be consistent with the data recorded on those documents. Authors can customize this wording as needed.